Productivity improvements of up to 85% in testing processes and 40% in development processes are reported in one of Anthropic's customer case studies as evidence of AI's concrete value. The figures describe internal production innovation, which the case study reports separately from a 50% cut in document review times. They belong to Nomura Research Institute (NRI), a Japanese consulting and IT solutions firm.